Daniel administers cloud infrastructure for a video game studio with several Google Cloud projects. A colleague mentions having adjusted the storage and key settings for one of them last week, but cannot remember which project or what changed.

The Claude Compliance API activity feed holds the record. When the Google-managed data controls of a Google Cloud project are updated, it logs `platform_google_managed_project_data_controls_updated`, a `PlatformGoogleManagedProjectDataControlsUpdated` object.

```
GET /v1/compliance/activities?activity_types[]=platform_google_managed_project_data_controls_updated
```

Two fields answer Daniel's questions. `gcp_project_number` is a string giving the number of the Google Cloud project whose data controls were updated. `updates` is an array listing the changes applied in that update, such as a changed encryption key or Cloud Storage bucket for a region. Since `updates` is optional, any script he writes should check that it exists before looping over it.